On Friday afternoon, Priya, an Owner of her publishing company's Claude Enterprise organization, clicks "Export logs" to get the organization's activity record. Nothing downloads, and her inbox is still empty ten minutes later. She considers leaving it all until Monday.

Audit log exports in Claude Enterprise arrive by email. The Owner who requested the export receives a message containing a download link, and there may be a delay between triggering the export and getting that message while the logs are aggregated. An empty inbox shortly after clicking is therefore not a sign of failure.

Waiting until Monday is the risk, because the download link is active for 24 hours. Priya should watch her own inbox, since she made the request, and download the file within that window.